A workforce planner at an insurance firm wants to know which professions lean most on AI agents at the office. She opens Anthropic's study "How people are using Claude Cowork," hoping to count accountants, lawyers and engineers among the users. The study cannot give her that count. Its 20-category taxonomy, applied to 1.2 million Cowork sessions sampled May 11–31, 2026, sorted each session by the work being done in it and ignored the job title of the person doing it. A figure such as 16.4% for content creation and copywriting therefore describes drafts, decks, posts and proposals, whoever produced them. Anthropic notes that people in marketing, communications, business development and project management are all likely to do such tasks. She can cite the shares as a picture of tasks, not of occupations.